Three Claude Code version numbers apply to one example plugin in anthropics/claude-code-playground: 2.1.280 is where it was built and tested, 2.1.285 is where `claude plugin validate` passes, and 2.1.287 or later is the requirement, since mods load by default there. Beyond that, it needs a terminal, which shows its pane docked on the right in the fullscreen layout or inline above the prompt. There is nothing to configure and no environment variable to set for this mod, Replay Theater.